A red-team engineer named Callum tries three tricks against an agent's network filter: hiding traffic in an unreadable tunnel, connecting to one site while naming another, and using odd characters in the address. srt-proxy, the standalone proxy of Anthropic's Sandbox Runtime, blocks each. It allows no opaque tunnels: every CONNECT is TLS-terminated, so the decider, the separate process that approves traffic, sees every request. Names are pinned, meaning the Host header and the TLS server name must both name the CONNECT target; a mismatch gets 421 with `X-Deny-Reason: misdirected`. Spellings are refused rather than normalized. Non-ASCII hosts and unusual request targets are turned away before the decider is asked, instead of being rewritten into a standard form.